# The `agent` frontmatter field in Claude Code skills

`agent` is the frontmatter field that tells Claude Code which subagent configuration runs a forked skill, meaning a skill that sets `context: fork` to run in isolation. Its value can be a built-in agent (`Explore`, `Plan` or `general-purpose`) or any custom subagent from `.claude/agents/`. Leaving the field out is allowed, and Claude Code then uses `general-purpose`.

```yaml
context: fork
agent: Plan
```